An agent in Claude Managed Agents does not have to receive every prebuilt tool. A developer who wants only some of them sets `enabled` to `true` or `false` on individual tools, and one who wants them all can turn on the whole set together. To limit which sites the web tools `web_search` and `web_fetch` reach, the settings are `allowed_domains` and `blocked_domains`. All of these controls apply to the toolset named `agent_toolset_20260401`.